**Trusting a 79.8% score after only two runs**

Twice, a prompt edit for Claude Sonnet 5 posted 79.8% on a pair of evaluation runs and looked like a win. Three additional runs put one edit at 74.3% and the other at 73.7%. Noise on the 57 held-out tau2-bench retail tasks was large, since repeating a starting configuration with nothing altered could shift the result by up to 5 tasks. Both cases arose in September 2026 searches that Anthropic drove with `hillclimb`, the Claude API skill command that confirms its winner on fresh runs.